# How to Review Members' Connector Requests

These steps use the Claude platform's beta Connector Requests API to decide on the directory connectors that an organization's members have asked for.

**1. See what has been requested.** Call List Connector Requests. The organization's requests come back with the most recently requested at the top.

```
GET /v1/organizations/connector_requests
```

**2. Find out who asked.** For one connector, put its `directory_connector_id` in the path of List Connector Request Requesters. The result names the members who asked for that connector, with one entry per request and the newest first.

```
GET /v1/organizations/connector_requests/{directory_connector_id}/requesters
```

**3. Approve if the organization should have the connector.** Approve Connector Request does two things: it enables the connector for the organization, and it approves every member who is waiting on it.

```
POST /v1/organizations/connector_requests/{directory_connector_id}/approve
```

**4. Otherwise, deny.** Deny Connector Request turns down every member who is waiting on the connector. Use `block` if the connector should be blocked as well, which means that members can no longer ask for it.

```
POST /v1/organizations/connector_requests/{directory_connector_id}/deny
```

Both decisions apply to all waiting members together, so the list from step 2 is worth reading before either call.

Code that handles the API's `BetaConnectorRequestResolvedBy` type should expect either of two kinds of actor, a `BetaConnectorUserActor` or a `BetaConnectorAPIActor`.